**Q: After our admin rolled out the policy against long-term Amazon Bedrock bearer tokens, a teammate still managed to generate one. Is the policy broken?**

Probably not, because that policy was never about generation. The Deny on `bedrock-mantle:CallWithBearerToken` and `bedrock:CallWithBearerToken`, conditioned on the token type being `LONG_TERM`, blocks *using* a long-term token (Amazon Bedrock API key) to call Amazon Bedrock. It doesn't stop anyone from creating one. To judge whether the policy works, check whether calls made with the token are refused for an IAM user that the policy covers.

Generation is controlled by separate policies. AWS describes them in the Amazon Bedrock User Guide, under "Control permissions for generating and using Amazon Bedrock API keys."